**Participant video and screen shares compared in `@zoom/videosdk-react`**

The Zoom Video SDK's React package renders participant video and shared screens with parallel sets of hooks and components. The Zoom plugin in Anthropic's knowledge-work-plugins repository, a partner-built Claude plugin, describes both, and they differ in what the hook returns and what the player accepts.

| | Participant video | Screen share |
|---|---|---|
| Hook | `useSessionUsers()` | `useScreenShareUsers()` |
| Result | Array of Participant objects | User IDs of those currently sharing |
| Player | `VideoPlayerComponent` | `ScreenSharePlayerComponent` |
| Player prop | `user` | `userId` |
| Required container | `VideoPlayerContainerComponent` | `ScreenShareContainerComponent` |

On the video side, `useSessionUsers()` tracks all participants in real time with reference stability, and each object carries fields such as `userId`, `displayName` and `bVideoOn`. The whole object goes to the player, which draws one participant's stream and must be wrapped in its container:

```tsx
<VideoPlayerContainerComponent style={{ width: '100%', height: '400px' }}>
  {participants.map(participant => (
    <VideoPlayerComponent key={participant.userId} user={participant} />
  ))}
</VideoPlayerContainerComponent>
```

Screen share players receive only an ID, and they too need their own container:

```tsx
const screenshareusers = useScreenShareUsers();

<ScreenShareContainerComponent>
  {screenshareusers.map(userId => (
    <ScreenSharePlayerComponent key={userId} userId={userId} />
  ))}
</ScreenShareContainerComponent>
```

Starting a share is handled by a third hook with a similar name. `useScreenshare()` manages screen sharing and returns `ScreenshareRef` and `startScreenshare`. The ref is attached to `<LocalScreenShareComponent ref={ScreenshareRef} />`, and a call like `startScreenshare({ audio: true })` begins the share. In short, `useScreenShareUsers` reports who is sharing, and `useScreenshare` begins a share.